**Terms for sending Security posture activities from the Compliance API to a SIEM**

**Activity Feed.** The Compliance API endpoint `GET /v1/compliance/activities`. Its response holds activities in a `data` array. Reading Security posture activities from it takes a Compliance Access Key that covers the organization and has the `read:compliance_activities` or `read:org_audit` scope.

**Security posture activity.** An activity whose `type` is `org_security_control_attestation_updated`. Its `control` field names a security control (one recommended setting or practice), `action` says what happened to the control's attestation (a person's recorded statement about it), and `status` gives the attestation's value.

**SIEM.** A security information and event management system, the destination for these activities.

**Unrecognized type.** A `type` that your handler has no case for. In an integration that ingests the whole feed, the handler has to forward such an activity. If it drops unknown types, Security posture activities reach the handler and go no further.

**Unrecognized field value.** A value inside a field that the handler has not seen before, for example in `control`, `action` or `status`. It gets the same treatment as an unknown type: pass it through.

**Stored time.** The moment at which your integration saved an activity, as opposed to the activity's own `created_at`. A Security posture activity can become queryable with a `created_at` that is already in the past, so the two can differ. Alerts can be driven by stored time, and Anthropic's "Detect changes in Security posture" page covers how.

**OCSF.** The Open Cybersecurity Schema Framework. Security posture events can be expressed in it, and Anthropic's "Map Security posture events to OCSF" page gives the mapping.